**Exercise: match each proposed change to a term in Claude's task-time equation**

A task on the Claude API takes roughly this long:

> task time = calls × time to first token + output tokens ÷ output speed + everything else

The equation yields five routes to a shorter task: fewer calls, a shorter time to first token (the delay before a response starts), fewer output tokens, faster output, and less time outside the model. Assign each idea from a team's backlog to a route.

**Backlog**

- A. Merge two consecutive requests into one.
- B. Cache a long, repeated part of the prompt.
- C. Have the model think less, even though users never see its thinking.
- D. Speed up a slow search tool that the agent calls.
- E. Stop triggering rate-limit retries.
- F. Switch to a smaller model in the hope of more tokens per second.

**Answers**

A targets the number of calls. B targets time to first token, since reading uncached prompt text is part of that delay. C reduces output tokens, because thinking counts whether it is displayed or hidden. D and E both fall under "everything else," the time outside the model, which also takes in the network, queues, a compaction and the application's own processing. F aims at faster output.

**Follow-up:** has sorting the backlog shown which ideas work?

It has not. The equation is a first-order approximation: it suggests the order in which to try changes and gives no verdict on any of them. Idea F is a good illustration, because a smaller model may finish later, and only measurement would reveal it. The same goes for a prefetch that ends up delaying the first token.